A portfolio manager receives a peer table with a single average at the bottom of each column. She cannot tell from it how widely the companies are spread or where the typical one sits. The comps-analysis skill in Anthropic's financial-services repository, which teaches Claude comparable company analysis, holds that the median and quartiles reveal more about a peer group than the average does. Its output checklist requires at least 5 statistics: Max, 75th percentile, Median, 25th percentile and Min. The skill's formula reference gives an Excel function for each:

```excel
=MAX(range)              // Maximum value
=QUARTILE(range, 3)      // 75th percentile
=MEDIAN(range)           // Middle value
=QUARTILE(range, 1)      // 25th percentile
=MIN(range)              // Minimum value
```

With those five rows in place of the lone average, the manager would see the highest, lowest and middle values along with both quartiles.